An executive assistant is briefing her boss before a second meeting with a potential client. She needs to know when the two sides last met, what came up in that conversation, and what details the firm has on file.

The Affinity plugin for Claude, which brings a firm's Affinity data into the Claude conversation, lists five tools whose names fit these questions. Three are meeting and transcript tools: `get_meetings`, `get_meetings_for_entity` and `get_transcript_fragments`. Two are entity field tools: `get_entity_fields` and `get_entity_field_values`. All five carry the `get_` prefix. According to the plugin's listing in the Claude marketplace, every meeting logged by the user's firm is available directly in the conversation, and meeting preparation is one of the uses the listing names.